**The folder trust prompt in Claude Code 2.1.326**

The folder trust prompt is the question Claude Code shows about trusting a folder, and it appears both at launch and in the `/cd` command. Version 2.1.326 (November 16, 2026) improved it in both places to name the project settings files that Claude Code would load. The launch version of the prompt received a further addition: it marked the files that run commands.